# Overheard at a pairing session: a refusal with no fallback

Priya and Tomás were debugging a writing assistant that uses message threads, the Claude Messages API beta (header `message-threads-2026-08-12`) in which the server keeps the conversation between requests. The app runs Claude Opus 5.6 on the Claude API with server-side `fallbacks`.

**Tomás:** The response has `stop_reason: "refusal"`, no error, and no sign a fallback model ran. Did we misconfigure something?

**Priya:** Not necessarily. On Claude Opus 5.6 or Claude Sonnet 5.6 threads, the API might pass over the fallback models without reporting an error and hand back the refusal.

**Tomás:** How do we get them tried?

**Priya:** Send the whole conversation without `thread`. If the call goes through a tool runner that uses a thread, switch the thread off there.

**Tomás:** Could I just continue the thread with the user's next message?

**Priya:** No. After a refusal you don't continue. You start a new thread, and the turn that caused the refusal is left out or reworded. The SDK's thread helper already behaves that way.

**Tomás:** Suppose a fallback model does answer on a thread. Then what?

**Priya:** You'll see a `fallback_message` entry in `usage.iterations`, and you have two options. One is a new create request, meaning `"thread": {"type": "create"}`, with the full conversation, that response and the next message included. Keep the server-side fallback beta header on it. That is what the helper sends.

**Tomás:** And the other?

**Priya:** If we want to stay with the fallback model, we start a new thread whose `model` is the one from that `fallback_message` entry, and we send no `fallbacks` at all.